Some indexed content stays unlocked after a Claude Enterprise organization revokes its own encryption key. The reason is the key that encrypts it: anything indexed for search before the organization's key took effect sits under Anthropic's key, and only an update or a deletion ends that state. An old chat that nobody has updated since before setup is an example. This content is the category of search indexes from before key setup, an exception to what a customer-managed encryption key (CMEK) covers.